# Design note: which Claude Code command changes which setting

Claude Code spreads configuration across several commands. Some take a plain-language description, and others present choices to select from.

## Described changes

`/update-config [request]` is a bundled skill. You describe a settings change and Claude edits the matching `settings.json` file. Suitable requests include allowing a command, setting an environment variable and adding a hook. For example:

```
/update-config allow the npm test command
```

`/statusline` also accepts a description, in this case of the status line you want. Run with no arguments, it auto-configures the status line from your shell prompt.

## Selected options

`/config` is the place for options such as theme and model, so those shouldn't go to `/update-config`. It also holds Editor mode, where you toggle between Vim and Normal editing modes. The separate `/vim` command was removed in v2.1.92.

`/theme` is a dedicated command for the color theme. Its list contains:

- `auto`, which follows the terminal's light or dark background
- light and dark variants
- daltonized themes, which are colorblind-accessible
- ANSI themes, which draw on the terminal's color palette
- custom themes from `~/.claude/themes/` or from plugins

The **New custom theme…** entry creates a custom theme.

## Lookup table

| Change | Command |
|---|---|
| Allowed command, environment variable or hook | `/update-config` |
| Status line | `/statusline` |
| Model | `/config` |
| Vim or Normal editing | `/config` → Editor mode |
| Color theme | `/theme` or `/config` |